**`message_delta`: third of the four closing events**

`message_delta` delivers the resumption token when a stream pauses under Resumable Messages, a Claude API beta. For a pause inside a text block, it follows a `content_block_delta` and a `content_block_stop` marked `"incomplete": true`, and it precedes `message_stop`. Its data looks like this:

```json
{"type": "message_delta", "delta": {"stop_reason": "max_tokens", "stop_sequence": null, "stop_details": {"type": "max_tokens", "resumption": {"type": "available", "token": "..."}}}, "usage": {"output_tokens": 32768}}
```